**Q: The authorization server already vetted the agent's grant. Does my MCP server really need to validate tokens from a self-hosted Claude Managed Agents deployment again?**

Yes, it has its own checks to make. The authorization server validates the workload authorization grant, the JWT that the deployment signs and trades for an access token. Your MCP server validates the access token. Before acting on a request, either verify the token or introspect it, and check four things: issuer, expiry, scope, and audience.

A missing or invalid token gets `401`, and a missing scope gets `403`. Separately, keep tokens out of tool results and out of tool descriptions.